# What a stored exchange shows, and where its evidence ends

A Safety Case is a case that Anthropic sends to an organization, listing flagged messages for the team to investigate. The Safety Cases API, a beta part of the Compliance API, returns each flagged message as a `compliance_review_item`. One read answers two questions. `details.content` shows what was sent, and `actor` shows the sender that Anthropic recorded. Around these sit `item_id`, `organization_id`, `workspace_id`, `user_profile_id`, `created_at`, `content_expires_at`, and `read_reason`.

Inside `details`, `message_id` and `model` identify the exchange. A `content` object of type `create_message` pairs the stored `request`, with fields such as `model`, `max_tokens`, and `messages`, with the stored `response`. When Anthropic stored no response, `response` is `null`.

An investigator should keep two limits in mind.

The first limit concerns fidelity. The content is not an exact copy of the original exchange. Anthropic removes thinking blocks, redacts MCP server tokens, and cuts some URLs down to their host. An image or a document can appear as resized images or as a placeholder. A comparison against the application's own record of the request can therefore show differences that come from these changes, and a bare hostname in a prompt may have been a longer URL.

The second limit concerns authorship. On Claude Platform, even the most personal-looking sender type, `user_actor`, identifies an account and does not establish who typed the prompt. To find the person who wrote it, match the message ID against the organization's own logs.